After a client interview, a student types "eviction defenses" as his research topic and expects a plan in return. His client's actual trouble is a broken heater and unpaid rent.

Step 1 of the `research-start` skill, in Anthropic's legal-clinic plugin from the anthropics/claude-for-legal repository, requires something sharper before the roadmap is built. It names "eviction defenses" as the kind of question to avoid, and offers this instead: "habitability defense to nonpayment eviction in [State], specifically whether a broken heater qualifies and whether the tenant had to give written notice."

When a question is too broad, the skill tells Claude to narrow it together with the student and handle the separate questions one by one. The sample wording is: "That's three research questions. Let's take them one at a time. Which first?"